**How to check a Safety Case response file in Python before you upload it**

With Enterprise Frontier Safeguards (beta), your team can answer a Safety Case, Anthropic's request to investigate messages, by writing a JSON response file. Anthropic sends no warning about an invalid file, and the first valid response it reads can't be changed. A local check catches format errors early:

```python
import codecs, json

REQUIRED = {"schema_version", "case_id", "submitted_at", "determination"}
ALLOWED = REQUIRED | {"policy_categories", "verdicts"}
BOMS = (codecs.BOM_UTF8, codecs.BOM_UTF16_LE, codecs.BOM_UTF16_BE)

def unique_keys(pairs):
    assert len({k for k, _ in pairs}) == len(pairs)
    return dict(pairs)

def check(raw: bytes, case: dict):
    assert len(raw) <= 256_000 and not raw.startswith(BOMS)
    r = json.loads(raw, object_pairs_hook=unique_keys)
    assert REQUIRED <= r.keys() <= ALLOWED
    assert type(r["schema_version"]) is int and r["schema_version"] == 1
    assert r["case_id"] == case["id"]
    cats = r.get("policy_categories", [])
    if r["determination"] == "violation":
        assert 1 <= len(cats) <= 4 and len(set(cats)) == len(cats)
        assert set(cats) <= set(case["policy_categories"]) | {"other"}
    else:
        assert r["determination"] == "no_violation" and cats == []
    ids = [v["item_id"] for v in r.get("verdicts", [])]
    assert len(set(ids)) == len(ids)
    assert set(ids) <= {t["item_id"] for t in case["transcripts"]}
```

The first lines enforce plain JSON of at most 256 kB (read cautiously as 256,000 bytes), with no byte order mark and no repeated key. Windows PowerShell 5.1 adds such a mark, and Anthropic then treats the file as no response. The key test demands four fields and permits only two more.

A `violation` needs one to four distinct, confirmed categories, taken from the case's own list or `other` if none fits. A `no_violation` takes an empty list or none. The optional `verdicts` list can skip messages, but it can't be `null`, repeat an `item_id`, or name a message outside the case.

Confirm three things separately: `submitted_at` is an ISO 8601 time with an offset such as `Z`, each verdict has a `determination`, and the upload uses the bucket's default encryption.